**Decision guide: does the Knowledge Catalog plugin match the job?**

The Claude plugin marketplace on claude.com includes a plugin called Knowledge Catalog. A reader deciding whether to look into it can compare their own needs with what its listing states, using the questions below.

*Which system needs to be reached?* According to the listing, the plugin connects to Knowledge Catalog. It is a candidate when Knowledge Catalog is the system that a user wants to connect to.

*What kind of work is involved?* The listing gives four purposes for the connection: discovering, managing, monitoring, and governing. A task that falls under one of those verbs fits the stated purpose.

*What is the work performed on?* The description refers to "data and AI artifacts", so both data and AI are named in its coverage.

*How far does it reach?* The listing sets the scope as "across your data platform", meaning the platform belonging to the user.

*Where can a reader look further?* The plugin's page, https://claude.com/marketplace/plugins/knowledge-catalog, offers a "View source" link under "Plugin source". The same page showed 619 installs when it was recorded.